**Before startup and after startup: two logs**

Self-hosted Claude Managed Agents changes the database schema first and starts its servers second, and each phase has its own record. Events from the schema change go to the migration log, while everything later belongs to the server log. Operators on Docker Compose can see both with one command, issued from the directory where `docker-compose.yml` lives:

```bash
docker compose logs migrate cma-server
```